Ten models accept an effort setting at the message level on the Google Cloud platform that Anthropic operates, Claude Models on Google Cloud (Anthropic managed). They are Claude Haiku 5.5, Claude Sonnet 5.5, Claude Sonnet 5.6, Claude Opus 5, Claude Opus 5.5, Claude Opus 5.6, Claude Mythos 5.1, Claude Fable 5.1, Claude Mythos 5.2 and Claude Fable 5.2. The support is beta, not general availability. The capability is called per-message `effort`, and it travels in the `output_config` of a system message.